**Collecting a large output after a data analysis batch**

A dataset-summary job on Claude's Message Batches API can produce a big results file, which is why streaming it is preferred over pulling it down in a single download. There are two places to get the output. The Console is one, but only if your organization's permissions allow that. The other is a property on the Message Batch object itself, named `results_url`.